**Q: Am I right that in the Simple Chat App demo for the Claude Agent SDK, the frontend only ever sees the agent's text, with no sign of tool calls or of when a query ends?**

That is mistaken. The server in Simple Chat App (`simple-chatapp` in anthropics/claude-agent-sdk-demos) reports agent activity to the client over its WebSocket with three message types:

```
{ type: "tool_use", toolName: string, toolInput: {...} }
{ type: "result", success: boolean }
{ type: "error", error: string }
```

A `tool_use` message means a tool is being used, and it gives the tool's name in `toolName` and its input in `toolInput`. Completion of a query is signalled by `result`, which carries a `success` boolean. When an error occurs, the server sends `error` with a string in its `error` field.